**Can I send only the new messages to the Claude API?**

*My agent makes dozens of calls over one growing conversation, and I've always understood that you must resend the full history each time. Still true?*

Not always. A message thread, used through the `thread` field of a request, lets each call after a conversation's first send only its new messages. The first call is sent in full.

Threads suit many calls over one append-only history, with gaps shorter than a thread lasts and something heavy to leave out, such as large payloads. The model still reads the whole conversation, so keep prompt caching on. A thread also holds part of the request fixed, which clashes with mid-conversation edits to `system` or `tools`. Inspect a request as sent, since an SDK helper or tool runner can add `thread` itself.